"Anyone with the link" is the sharing option in Claude Docs for sharing a doc by link. According to Anthropic's Claude changelog entry of Dec 14, 2026, setting it takes three steps: open the doc, click Share, and choose Anyone with the link. The access that the link grants is limited, because people who open a doc from it can only view it.